**Selected the key and saved. That felt too short.**

*Q: I picked our customer-managed key under Encryption key in the Claude Console and hit save. Did I skip something?*

That depends on where the workspace stores data. With Anthropic-managed storage, you're finished: selecting the key and saving is the last step. Customer-owned storage adds a step that comes earlier, which is connecting a storage destination to your organization under **Storage destinations** before you attach the key. A workspace that uses Enterprise Frontier Safeguards (EFS, in beta) follows the steps in the guide for setting up EFS on Claude Platform. Settle the storage question ahead of time for any other workspaces, because attaching a customer-managed key, the key held in your own key management service, can't be reversed.